**A pass doesn't always mean a pull request was scanned**

Dependabot pull requests can pass the Claude Security job in GitHub Actions without any scan having run, which leaves reviewing those changes to you. Drafts opened from one of your repository's own branches also pass without a scan, and that lasts until they're marked ready for review. Both cases are how the sample workflow behaves in the GitHub Actions guide for Claude Code's Claude Security plugin.